**Non-inferiority fallback in the clinical-trial-protocol skill**

The clinical-trial-protocol skill in Anthropic's life-sciences repository handles a non-inferiority trial (one showing that the intervention is not worse than control) the same way it handles a failure of its calculator script. Claude is told to follow the "If script fails" steps, which base enrollment on similar trials. It is also told to show the "If sample size calculation fails" warning, replacing the `[error message]` placeholder with this text: "The calculator cannot size non-inferiority trials because it takes no non-inferiority margin."